A plant's declared time configuration is marked as checked, along with the date, once two systems' timestamps for the same event show no skew or differ only within recording granularity, since that shows the declaration fits the data. If the systems have no event in common, the configuration stays declared but untested: it is logged as unverified and goes on the gaps list. Both outcomes belong to the offset self-check in Claude for Manufacturing's onboarding time interview.